Build with WordPress, a plugin in the Claude plugin marketplace, is used by asking Claude to build WordPress projects. The listing's usage instructions say that when a user makes such a request, "the right skills activate automatically." One example request that the listing offers is "I need a custom block that displays team member cards."